Prompt-opener cleanup, meaning removal of dated ritual from the start of a prompt, does not always lower the cost of a Claude-powered app. In one measured case the opener forced plan files, a re-read after every edit, and the full test suite after every change, all of which look likely to inflate turns. The point prediction for the cleaned cell (a cell being one tested configuration) was a ~32% cut. Nothing was saved: both cleanup cells came in above the ceilings of their pre-registered 80% cost intervals.